**What happens if I mistype the tag key in a project tag filter? I'd expect to notice right away.**

You might not, because the results can look plausible. In the Usage and Cost Analytics API (beta header `analytics-usage-cost-2026-08-24`), a filter on a tag key that your organization hasn't created behaves in one of two ways. With a value, it matches nothing, so the report has no rows. With an empty entry, it matches all usage, so the filter narrows nothing. Whenever a project tag filter returns either extreme, compare the key with the ones your organization created. For the no-rows case, check the value's case too, since values are case-sensitive.